**`tool_use_id`, `content`, `is_error`: three fields of a bash failure report**

`tool_use_id`, `content` and `is_error` together report a failure from the Claude API bash tool (`bash_20250124`) inside a `tool_result` block. The first identifies which of Claude's calls the block answers. The second holds a message describing what occurred. The third, set to `true`, marks the call as failed. The same three fields serve when a single command fails and when the whole bash session breaks.

```json
{
  "type": "tool_result",
  "tool_use_id": "toolu_01A09q90qw90lq917835lq9",
  "content": "bash: nonexistentcommand: command not found",
  "is_error": true
}
```